After two regional bus operators merged, one developer inherited both of their nightly jobs that sort passenger feedback with Claude. One company reached Claude through AWS and the other through Google Cloud. He wants to submit the feedback in bulk and collect results later, and he worries that this will dictate which cloud survives.

It does not have to. Batch processing of Messages API requests, done with the Message Batches API, is offered on three platforms:

- the Claude API
- Claude Platform on AWS
- Claude Models on Google Cloud (Anthropic managed)

Each of the three supports it with all models, and the feature's status is stable on each. Provided the inherited accounts are on Claude Platform on AWS and Claude Models on Google Cloud (Anthropic managed), both jobs can adopt batching where they are, with no change of model needed for it.